**Q: If I check "Block all workspace folders" in Claude for Government, is Claude Desktop useless for our people?**

No. **Allowed workspace folders** is the Config page setting that decides which folders members can pick as a project folder in Claude Desktop, and its default is **Any folder**. Checking **Block all workspace folders** allows none of them. Even then, Claude can still work in Chat and Cowork, using folders it creates inside its own sandbox. What members lose is the ability to choose a folder on their device as the project folder. Tenant administrators and organization owners find the setting in the admin portal on the **Config** page, under Sessions and access.